A link that opens the Claude mobile app's new Claude Code session page on a particular branch has to name the repository as well, because a branch can't be given alone. On `https://claude.ai/code/new`, the GitHub repository goes in `repo`, written as `owner/name` (for example `acme/web-gateway`), and the branch of that repository goes in `branch`, which depends on `repo`. Branch selection happens in the iOS or Android app; a browser that receives the link when the app is missing disregards it.

```text
https://claude.ai/code/new?branch=main&repo=acme/web-gateway
```